A client consuming a streamed Claude Messages API response finds out why generation stopped, and how many output tokens were produced, near the end of the stream. Both values share one payload, such as this one with stop reason `end_turn` and 12 output tokens:

```json
{"type":"message_delta","delta":{"stop_reason":"end_turn"},"usage":{"output_tokens":12}}
```

That event is `message_delta`. The signal that the stream is over is a separate Server-Sent Event, `message_stop`, whose data is `{"type":"message_stop"}`.